**I thought the EFS bucket blocked permanent deletes everywhere. How can media versions be erased?**

The block is narrower than that. In the Enterprise Frontier Safeguards (EFS) template for a customer-held S3 bucket, the deny on `s3:DeleteObjectVersion` covers `slab/` and `safeguards-data/slab/`. Media has a dedicated role for permanent deletion: Anthropic's media purge uses `anthropic-efs-${RoleDigest}-media-erasure`, named with the stack's RoleDigest value.

That role's policy has two statements. `ListMediaVersions` allows `s3:ListBucketVersions` when the prefix is `media/*` or `safeguards-data/media/*`. `HardDeleteMediaVersions` allows `s3:DeleteObjectVersion` on objects under those same two folders. The role is granted nothing else, so it can't read object contents, write objects or act on any other folder.